**zoom-meeting-sdk-windows: playing a raw YUV file**

The zoom-meeting-sdk-windows skill in the partner-built Zoom plugin (anthropics/knowledge-work-plugins) gives an ffplay command for watching raw YUV video captured with the Zoom Meeting SDK for Windows. Its example uses 1280x720 as the frame size and `output.yuv` as the file:

```cmd
ffplay -video_size 1280x720 -pixel_format yuv420p -f rawvideo output.yuv
```

The command names the dimensions, the I420/YUV420 planar pixel format and the raw input type, since the file has no header to describe them.